**Transcript and login-expiry warnings in Claude Code 2.1.217**

Claude Code 2.1.217 added warnings for two situations in which transcripts had been lost silently. The first is when transcript writes are failing, for example because the disk is full. The second is when session saving is off due to an inherited environment variable. The release also changed the timing of the login-expiry warning, which appears 3 days before expiry instead of 5.